Handling inquiries in Anthropic's Small Business plugin through connected tools takes both HubSpot and a mail connector (Gmail or Microsoft 365), with Calendar and RingEx Chat as optional extras. Without those tools, the owner forwards or pastes the inquiries instead, and the skill involved is `speed-to-lead`. Writing outreach has a lighter requirement: a mail connector alone, either Gmail or Microsoft 365, with Apollo, Clay, HubSpot and Mailchimp optional. When nothing is connected, that skill, `outreach-composer`, produces drafts only, to be pasted wherever the owner likes.